`last_verified` and `freshness_window` each have a strict format in the legal-builder-hub plugin from Anthropic's claude-for-legal repository. `last_verified`, the date the author last confirmed a skill's bundled references, must be an ISO 8601 date written `YYYY-MM-DD`, and a future date is treated as `unknown`. `freshness_window`, the period that verification holds, must be `N days`, `N months` or `N years`, where N is a positive integer no greater than 120.

```yaml
last_verified: 2026-04-15
freshness_window: 6 months
```